**`bill_to: "self"` in Linked billing**

`bill_to` is a field of `billing_policy`, the request body parameter that chooses who pays under Linked billing, a beta feature of Claude Platform OAuth apps on the Claude API. The value `"self"` makes the app's operator, the organization that runs the app, pay for the request. Leaving `billing_policy` out has the same result. In both forms, the operator still puts the customer's user profile ID in the `anthropic-user-profile-id` header, which makes the request count in that profile's usage.

```json
{"type": "billing_policy", "bill_to": "self"}
```